An open-source maintainer keeps her Claude Code catalog file in an unusual folder of a GitHub monorepo. Naming that location worked in settings, so she tried reusing the same fields when listing an individual plugin in the catalog.

The `github` type has two field sets in Claude Code. As a marketplace source, which locates `marketplace.json`, it takes `repo`, `ref`, `path`, and `sparsePaths`. Here `path` is the marketplace file's path inside the repository, defaulting to `.claude-plugin/marketplace.json`, and `sparsePaths` lists directories for a sparse checkout.

```json
{
  "source": "github",
  "repo": "acme/monorepo",
  "ref": "main",
  "path": "tools/marketplace.json"
}
```

As a plugin source, the object inside a plugin entry that says where that plugin is fetched from, `github` takes `repo`, `ref`, and `sha`. It has no `path` field, so she should drop `path` from the plugin entry.